An auto-join pattern in Claude Tag, a row in the **Auto-join channels** table, doesn't turn Claude on in a Slack channel. While the **Enable Claude Tag** switch that covers a matching channel is off, Claude doesn't join it. A new channel has no setting of its own, so it follows its workspace's setting, or the setting on the **Slack** page when the workspace has none. To have Claude respond in a matching channel while it's off elsewhere, turn on that channel's own **Enable Claude Tag in this channel** switch.